A mobile developer named Tomás has written reusable instructions that tell Claude Code how to review his team's iOS pull requests. He saved them in a folder called `ios-pr-review` and typed "iOS PR Review!" as the title at the top of the file.

What Tomás is building is an Agent Skill, and that title breaks the rules for its `name` field. The `name` is a required field in the frontmatter, the YAML block that opens SKILL.md, and it identifies the skill. It may contain only lowercase letters, numbers and hyphens, so capitals, spaces and the exclamation mark have to go. Its maximum length is 64 characters. It should also match the skill's directory name, which gives Tomás his answer:

```yaml
---
name: ios-pr-review
description: Reviews iOS pull requests. Use when asked to review an iOS PR.
---
```